**Checklist: bringing Claude Managed Agents to another platform**

Use these steps when your team plans to run Claude Managed Agents somewhere it hasn't run before.

1. **Confirm availability.** The product is in beta everywhere it is offered: the Claude API, Amazon Bedrock, Claude Platform on AWS, and Claude Models on Google Cloud (Anthropic managed). Its beta header is `managed-agents-2026-04-01`.

2. **Find the platform's exceptions.** Amazon Bedrock lacks some of the security settings and gives others different defaults, so look up what differs before applying any recommendation. AWS publishes a page on security and IAM roles for Claude Managed Agents that covers what you secure there. On Claude Models on Google Cloud (Anthropic managed), understand access through Google Cloud IAM before treating workspaces as an access limit.

3. **Decide where tools run.** A cloud sandbox is the recommended choice, and Anthropic secures it. Pick a self-hosted sandbox only when tools must run on infrastructure you control; isolation and hardening then fall to you.

4. **Plan for stored transcripts.** Sessions are stateful resources, and a transcript stays until you delete it. Managed Agents is not eligible for zero data retention (ZDR). The one exception is self-hosted Managed Agents under Legacy ZDR.

5. **Audit the agent's configuration.** Update Claude Code, set up the `ant` CLI for the agent's workspace, and run this command from the Claude API skill that ships with Claude Code:

```text
/claude-api managed-agents-secure
```

It compares the agent, its environments and its vaults with Anthropic's secure deployment guide and modifies nothing. The report names each setting to change, gives the recommended value, and lists the questions that only you can answer.